`block.type === "text"` is the check that unlocks `block.text` in the Claude API TypeScript SDK. The reply from `client.messages.create` is not a single string: `response.content` is `ContentBlock[]`, an array whose elements form a discriminated union, told apart by their `type` field. Code loops over the blocks and narrows each one before reading it. Skipping the check with `content[0].text` is a TypeScript error.

```typescript
for (const block of response.content) {
  if (block.type === "text") {
    console.log(block.text);
  }
}
```